**Fields in a Get Review Case 200 response (Claude API, beta)**

The Claude API's beta Get Review Case endpoint, `GET /v1/compliance/review/cases/{case_id}`, answers a successful request with status 200 and a JSON object describing one compliance review case, a record of messages that Anthropic flagged and sent to an organization to review. The object includes `id`, `created_at`, `updated_at`, `enforcement_action`, `enforcement_actions`, `organization_id`, `workspace_id`, `policy_categories`, `status`, `transcripts` and `type`. The value of `type` is `"compliance_review_case"`.